A manual thinking budget in the Claude API is the `budget_tokens` value in `thinking: {"type": "enabled", "budget_tokens": N}`, the legacy mode called manual extended thinking. It is a target for thinking tokens, not a strict cap, and it ordinarily must be smaller than `max_tokens` so the response has room. Interleaved thinking, where thinking happens between tool calls, lifts that rule: the budget then covers all thinking blocks of one assistant turn, which is an entire tool-use loop, and may exceed `max_tokens`. Claude 4.7 and later models reject manual extended thinking with a 400 error.